**An error that closed the job too soon**

A security-scanning service marks a background job as finished the moment any error about it shows up. Later events for that job then hit a missing record and throw exceptions.

The event was `workflow_run.error` from Claude Managed Agents (beta). It reports an error of a workflow run, the execution of an agent-written program that runs many agents, or a start that the server refused. Its `error` has a `type` and a `message` that is safe to log. A run ending in `error` receives this event first, with the same error, ahead of `workflow_run.status_ended`.

Log it without treating it as the end. Then check `workflow_run_id`: `null` means no run started. Any other value means the run should stay tracked until `workflow_run.status_ended` arrives.